**Where to attach your own page observation**

Imagine a browser turn that runs `left_click` and then `switch_tab`, and your application wants Claude to see the page without asking again. A fresh image or accessibility tree can ride along as an extra content block, but it has to go on the click's result, because a tab-management result must be exactly one `browser_state` block. Doing so is optional in the browser use tool (`browser_toolset_20260801`): supported models, `claude-sonnet-5-6` among them, typically end a batch by requesting the view themselves through an observation call, which is `screenshot`, `read_page` or `get_page_text`.